A bootcamp student named Amara has created a GitHub Personal Access Token and now sees two different variable names in her Python setup for the Claude Agent SDK. She cannot tell which one belongs where. Both are needed, in different places. In the Claude Cookbook's observability agent notebook (September 12, 2025), the `.env` file holds `GITHUB_TOKEN="<token>"`, and `load_dotenv(override=True)` loads it. The GitHub MCP server, a Docker container that gives the agent GitHub tools through the Model Context Protocol, receives the value under the name `GITHUB_PERSONAL_ACCESS_TOKEN`. That name appears twice: after Docker's `-e` flag and in the config's `env` key.

```python
load_dotenv(override=True)
github_mcp = {
    "github": {
        "command": "docker",
        "args": ["run", "-i", "--rm", "-e", "GITHUB_PERSONAL_ACCESS_TOKEN",
                 "ghcr.io/github/github-mcp-server"],
        "env": {"GITHUB_PERSONAL_ACCESS_TOKEN": os.environ.get("GITHUB_TOKEN")},
    }
}
```

For the demo, a fine-grained token with default options (public repos, no account permissions) is the easiest choice.